**Q: My MCP server just pushes jobs onto a queue, and the worker confirms a bit later. Under the SEP-1686 tasks design, do I have to hold everything up until the task exists?**

You don't. SEP-1686, the Model Context Protocol tasks proposal created 2025-10-20, signals task creation with a `notifications/tasks/created` notification, which enables fire-and-forget processing. The server accepts the request, begins processing it, and sends the notification once the task has been created, without blocking the initial request/response cycle.

The proposal singles out servers like yours, which dispatch work to background systems or queues. They can acknowledge the request immediately and send `notifications/tasks/created` after the background system confirms creation. SEP-1686 is a historical record of the experimental tasks feature in the `2025-11-25` specification and does not reflect later protocol changes.